Starting a Python MCP server as a remote server takes a `run` call that names the transport, as in the example below on port 8000. Calling `mcp.run()` with no arguments gives the default, which serves local tools. These two calls correspond to the two main transports that Anthropic's mcp-builder skill lists for FastMCP in its Python guide: Streamable HTTP for the first call and stdio for the second.

```python
mcp = FastMCP("example_mcp")

if __name__ == "__main__":
    mcp.run(transport="streamable_http", port=8000)
```